**`no command.run hook answered it` or `no answer came back`**

Either message shows up in Claude Code after you run a command that a mod added, as in `first-mod registered /tally but no answer came back`. There are two kinds of cause. First, no hook answered: the mod's module lacks a `command.run` hook, the hook's filter names a different command, or the hook returned `next(e)`. Second, Claude Code skipped the hook, which happens when it throws, exceeds its time limit, or returns a result of the wrong shape. Passing `focus: false` to `$.ui.open` is one way to end up with a skipped hook.